Farmers using a crop-planning agent wait while it pulls soil data, rainfall history and seed prices through tools. The developer can't decide whether they should see only what the agent is doing or also how it weighs the options.

Claude Opus 5.6 (`claude-opus-5-6`) supports both through the `display` field of the `thinking` object. Its `thinking` blocks, which hold reasoning and progress updates (longer text between tool calls), are empty by default. Two values fill them with summaries:

- `"updates"` summarizes each progress update and keeps reasoning hidden. It is in beta and requires the `thinking-display-updates-2026-08-18` beta header.
- `"summarized"` summarizes progress updates and reasoning, mixed together.

A status feed alone calls for `"updates"`. To include the reasoning, use this setting in Python:

```python
thinking = {
    "type": "adaptive",
    "display": "summarized",
}
```

The summaries aren't the model's original wording, so use them only for display.